Bluenote is a small life sciences company based in North America that builds AI agents with Claude, Anthropic's model, through the Claude Platform. Its customers are life sciences organizations, and its agents run critical operations for them: regulatory workflows, technical documentation, manufacturing and supply chain operations. Anthropic's customer case study on Bluenote describes the aim as enabling researchers to focus on science instead of paperwork.